**Q: I'm new to this. How should I package and upload my plugin marketplace for Claude's archive validation, and why might I get a 400 or 413?**

Validate Plugin Marketplace Archive (`POST /v1/organizations/plugin_marketplaces/validate_archive`, Claude Plugins API, Claude Enterprise only) expects form-data with a single field, `archive`. Its value is a `.zip` of the marketplace directory, sent as a file part that has a filename, for example `-F 'archive=@/path/to/archive'` in curl.

The zip may hold the directory's contents at its root, or inside one wrapping folder, the layout a Git host's download gives you. Compression must be DEFLATE or STORE, and the ceiling is 32 MB.

A 400 comes from a part lacking a filename, a second archive part, or any additional form field. A 413 means the archive exceeds 32 MB.